The `permissions` object holds tool usage permissions in Claude Code settings. In the inline settings example in the README of the Claude Code Base Action (`anthropics/claude-code-base-action`, which runs Claude Code in GitHub Actions), it contains two lists of tool names, `allow` and `deny`. The example places `Bash` and `Read` in `allow` and `WebFetch` in `deny`, all within the JSON given to the action's `settings` input:

```yaml
settings: |
  {
    "permissions": {
      "allow": ["Bash", "Read"],
      "deny": ["WebFetch"]
    }
  }
```